Webhooks in Claude Managed Agents reverse the usual direction of an API call: Anthropic makes the request, sending an HTTP POST to an HTTPS endpoint that you run whenever a Managed Agents resource, such as a session, changes state. They are an alternative to two other ways of tracking state, which are holding a server-sent events (SSE) stream open and polling the API on a schedule. Every delivery is HMAC-signed, and its body is limited to the event type and resource IDs.